**Glossary: terms behind the prefix check on Claude thinking blocks**

These terms apply to Claude Platform requests sent to a model with preserved thinking, such as Claude Sonnet 5.6 (`claude-sonnet-5-6`).

**Thinking block.** The part of an assistant turn that carries Claude's reasoning. Its text can be empty. An empty block still belongs to the turn and has to go back with it, because code that skips such blocks causes prefix check failures.

**Prefix.** Everything that came before a given thinking block: the `system` prompt, the `tools` definitions and each earlier message. The block's reasoning is about exactly that content.

**Prefix check.** The comparison that a request gets when it returns thinking blocks to a model with preserved thinking. The thing compared is each block's prefix.

**Failure by edit.** One of two ways to fail the check. After Claude wrote a block, someone altered `system`, `tools` or a message ahead of it.

**Failure by gap or reordering.** The other way to fail. A thinking block that sat between other thinking blocks is missing from the request or appears in a different position.

**Invalid thinking.** The thinking that already follows a change. The damage has limits on both sides: blocks positioned ahead of the change are unaffected, and so is whatever Claude reasons after the change is made.

**Relation to prompt caching.** Both mechanisms depend on earlier content staying the same. With caching, an edit costs a cache miss. With the prefix check, the edit invalidates the thinking that comes after it.

**Rebuilt conversation.** A saved conversation that the application reconstructs before continuing it. Rebuilding is a separate cause of prefix check failures and has its own fix.